**We're optimizing whole-task time only, so can I ignore when the first text appears?**

*Our users do watch the reply stream in, but end-to-end time is the metric we picked for our Claude API assistant.*

Since your users watch that first output, it still counts. A candidate change can shorten the whole task while pushing back the first visible output, meaning the first text or tool call that appears after any thinking.

When a candidate moves a second watched wait the wrong way, it is judged against the worst value you would accept for that wait. If you haven't stated one, the assumed limit is no worse than today. Stating a worst acceptable value for first output replaces that default.